The build-mcpb skill, from the mcp-server-dev plugin in anthropics/claude-plugins-official, attaches a warning about native extensions to its Python build instructions. In an MCPB bundle, which is a local MCP server packaged with its runtime, native extensions such as numpy must be built for each target platform. The skill's advice is therefore to avoid native dependencies in a Python MCPB server if that is possible.